**Sessions stay queued in a Claude Code self-hosted environment**

When sessions remain queued even though runners are online, the first question is how your Claude Code self-hosted environment (public beta for Team and Enterprise plans) gets its runners. With on-demand runners, the orchestrator is the component to inspect. Otherwise, adding more replicas helps, and so does waiting until a current runner drains and restarts. Those steps address one possible cause, which is that each online runner is locked to some other owner.